**Why a long-running chat kept counting as a session**

Days after moving into a sandbox where Claude runs code, a chat could still be counted as a session, even past November 20, 2026. The explanation was a gradual rollout: existing chats could receive the new counting rule later than new chats, and until then the previous one applied. That previous rule in the Claude Enterprise Analytics API made a Chat and Cowork unified chat a session once it entered a Cowork cloud session, a move that uploading some types of files could cause.